**Getting raw video or share data from one specific user**

An app built on the Zoom Video SDK for Linux that needs raw data from a particular participant starts from that participant's user object. Calling `user->GetVideoPipe()` gives access to the video, and calling `user->GetSharePipe()` gives access to the share. Either call hands back an `IZoomVideoSDKRawDataPipe*`, the object to subscribe to. The partner-built Zoom plugin in anthropics/knowledge-work-plugins, in its video-sdk skill, calls these objects user pipes and places them at Level 4 of the SDK's singleton hierarchy.

```cpp
IZoomVideoSDKUser* user = /* get from session */;
IZoomVideoSDKRawDataPipe* videoPipe = user->GetVideoPipe();
```